# How to write a compact advisor allowlist by grouping executors

An application that offers several Claude models with the advisor tool (type `advisor_20260301`, in beta on the Claude API) must know which advisor models each executor accepts. The executor does the task and the advisor gives it guidance. Nine executors fall into three groups with identical lists, and the lists build on each other, as this Python shows:

```python
NINE = {
    "claude-mythos-5-2", "claude-fable-5-2",
    "claude-mythos-5-1", "claude-fable-5-1",
    "claude-mythos-5", "claude-fable-5",
    "claude-opus-5-6", "claude-opus-5-5", "claude-opus-5",
}
THIRTEEN = NINE | {
    "claude-opus-4-8", "claude-opus-4-7",
    "claude-sonnet-5-6", "claude-sonnet-5-5",
}
FIFTEEN = THIRTEEN | {"claude-sonnet-5", "claude-haiku-5-5"}
```

1. Assign `NINE` to Opus 5.6, Opus 5.5, Opus 5, Fable 5 and Mythos 5. As advisors, these five models are accepted by all listed executors other than Fable 5.1, Mythos 5.1, Fable 5.2 and Mythos 5.2, which is why Opus 5 may advise Opus 5.6.
2. Assign `THIRTEEN` to Opus 4.8 and Opus 4.7. As advisors, this pair serves only Opus 4.8, 4.7 and 4.6, Sonnet 5 and 4.6, and Haiku 5.5 and 4.5. Do not reuse the set for Sonnet 5.5 or Sonnet 5.6, which reject both, as do Opus 5, 5.5 and 5.6 and the listed Fable and Mythos executors.
3. Assign `FIFTEEN` to Haiku 5.5 and Sonnet 5. The two added IDs travel together: each advises Haiku 5.5, Sonnet 5, Opus 4.6, Sonnet 4.6 and Haiku 4.5, and nothing else.
4. Enter the remaining executors from their own lists, since they match none of these sets.

A listed pair can still fail. Opus 5.6 is a Covered Model and requires 30-day data retention, even as advisor, unless the organization qualifies for zero data retention.